Keeping prompts under 100,000 tokens on Claude Haiku 5.5, the size above which long context prices apply, calls for some headroom. Anthropic's Messages API sessions grew by 10,000 tokens per user turn, and the prompt used to write a conversation summary overshot the configured limit by as much as 7,269 tokens. A limit of 90,000 therefore produced a peak prompt of 97,269 tokens. The limit in question is the trigger for compaction at a token threshold.